**How would you explain a share price lookup to Claude?**

A good explanation states that the tool retrieves the current price for a ticker symbol. It adds that the symbol has to be valid for a publicly traded company on a major US exchange such as NYSE or NASDAQ, and that the result is the latest trade price in USD. It says to use the tool when a user asks for a specific stock's current or most recent price. It also warns that nothing else about the stock or company is provided. In a Claude API request, this text forms the `description` of the `get_stock_price` tool.